**My Claude Tag API request came back with a channel setup error, yet the Activity Feed shows `ccr_agent_created` for that Slack channel. Surely a failed request shouldn't log a setup. Is this a bug?**

It's expected. A request that returns a channel setup error has already set the channel up before the error came back, so the feed reports that setup.

Any request that sets a channel up records two setup events: `ccr_agent_created`, and `ccr_agent_slack_binding_created`, which marks the channel being tied to its Slack IDs. Expect that pair whether the request succeeded or ended in a channel setup error. This applies to the Claude Tag API, which is in beta and open to Claude Enterprise organizations only.